Captions that a video model burns in from a prompt hallucinate, the `quickdesign` skill for Claude warns, so it never asks the video model (its default is `seedance-2.0-r2v`) to produce them. Accurate karaoke-style captions come instead from a dedicated subtitle endpoint that runs real automatic speech recognition (ASR) from ElevenLabs. Claude reaches that endpoint once the video has been generated, using the `quickdesign video subtitle` command of the QuickDesign CLI.